A first-time contributor, Grace, is browsing the Anthropic SDK for Python and notices that one folder is skipped by the project's style and type checks. She considers tidying it up and wants to know whether the gap is an oversight.

The exclusion is deliberate. The folder, `src/anthropic/_vendor/httpx_aiohttp/`, holds vendored code: a copy of the third-party httpx-aiohttp library. It is excluded from the SDK's own linting (automated style and error checks) and from its type-checking, so that it stays easy to compare with upstream, the original httpx-aiohttp project.

Grace can see how the exclusion is configured by looking at the `_vendor` entries in the repository's `pyproject.toml`. If she did edit the vendored files, the directory's `NOTICE.md` asks that the edit be recorded under its Modifications list.